**Half the systems at my job are old internal things with no Claude integration at all. Is there any way for Claude to work in them?**

Claude in Chrome, Anthropic's browser extension, covers that situation. Many everyday tools connect directly to Claude, but others don't, and Anthropic names internal dashboards, legacy systems, and vendor portals as examples. With the extension, Claude can work in these apps through the browser. It sees the page you have open and acts on it by clicking links, typing text, moving between pages, and filling out forms, using the logins you already have. If your company is on an Enterprise plan, note that Claude in Chrome is off by default until an admin turns it on.